The Models API lets an application check from code whether a Claude model accepts the web search tool or the code execution tool. Such a check matters because support for Anthropic-provided tools on the Claude API isn't uniform. Supported models vary from one tool to another, and they also vary between versions of the same tool, so compatibility depends on the tool and the version together.